**SDK messaging**

SDK messaging is the simplest of the three synchronization patterns in the Collaborative Apps guide of the Zoom plugin, which lives in Anthropic's knowledge-work-plugins repository. A Zoom App using it combines two SDK calls, `connect()` and `postMessage()`, and needs no server for state sync. The guide rates its complexity as low and recommends it for simple shared state, giving counters and toggles as examples.